**A web tool that is present but fails on every call**

Give the session's agent an allow list of `docs.example.com` and a listed subagent an allow list of `api.example.com`, and the two share nothing. Claude Managed Agents (beta) does not remove the web tool from that subagent in a multiagent session. Instead, all of its calls fail, a condition that the tool description also states to the model. Choosing subagent `allowed_domains` that fall within the session agent's list prevents the problem. The failure is recognizable as a `url_not_allowed` error containing the words `no domain is permitted`.